`/draft-offer` is a command in the HR plugin (`human-resources`) published in Anthropic's GitHub repository `anthropics/knowledge-work-plugins`. It drafts a complete offer letter for a new hire, including compensation details and terms. The skill file gives its usage as follows:

```
/draft-offer $ARGUMENTS
```

Its argument hint is `<role and level>`, which tells the user to supply the position and its seniority after the command name. The plugin is designed primarily for Cowork, Anthropic's agentic desktop application, though it also works in Claude Code.